**We want a mobile collaboration app with our own branding, built on the Zoom Video SDK for React Native. I figured the advice would be to take ready-made call controls and just restyle them. Is that what the Zoom Plugin for Claude suggests?**

No. For a branded mobile collaboration app, the React Native reference in the Zoom Plugin's Video SDK skill tells you to "Build custom session UI/UX with your own controls." The session interface and the controls in it are yours to design. The same scenario also covers what happens between participants while a session is running: it says to use chat together with the command channel for in-session interactions. The Zoom Plugin is the partner-built Claude plugin in Anthropic's knowledge-work-plugins GitHub repository.